The rules for stopping zero data retention (ZDR) govern a platform's customers who get ZDR instead of Enterprise Frontier Safeguards (EFS). They replace two of the usual EFS responses to a user profile check. One is moving traffic off EFS when `programs.efs.status` is `rejected`. The other is asking the Anthropic account team when a relied-on feature is `inactive` and the platform didn't remove the eligibility mark.